**A 2,000-token system prompt that Claude Haiku 4.5 couldn't cache**

At 2,000 tokens, a prompt falls short of the 4,096 that Claude Haiku 4.5 requires for prompt caching, but it's long enough for Claude Sonnet 5.6. Applications coming from Claude Sonnet 4, Claude Sonnet 4.5, Claude Sonnet 4.6 or Claude Sonnet 5 see their floor of 1,024 tokens cut in half. In both cases shorter prompts become cacheable, because the minimum cacheable prompt on Claude Sonnet 5.6 is 512 tokens.